**Waiting for an acknowledgment that never comes**

*We answered a Safety Case over HTTP yesterday. I assumed some separate receipt would follow. Should I keep waiting?*

The confirmation came back with the request itself. When you respond through the Safety Cases API (beta, part of the Compliance API), a 200 response returns the Safety Case in its closed state, with `status.reason.type` set to `responded`. That result confirms that Anthropic has received your response. Check what your tool recorded from yesterday's call: you want the 200 status and that field value. If nothing was saved, send exactly the same response again. An identical response returns 200 and changes nothing, so it is safe to repeat.